**Who removes stale files from the Claude memory directory?**

*We've had the memory tool in production for months, and `/memories` holds notes from projects that ended long ago.*

Your application does. The memory tool keeps its files in storage that you control: Claude only requests operations such as `create` or `delete`, and your code executes them. Expiration is therefore one of the safeguards you implement yourself. The recommended approach is a periodic cleanup that deletes memory files nobody has accessed in a long time. Base the decision on when a file was last accessed, so that notes Claude still reads stay in place while abandoned ones go. A recurring job over your memory storage can handle it, with an idle period that you choose.